**Q: We have a new developer joining next week, and I'd love to hand them something showing how we work with Claude Code. Is there a quicker way than writing it from scratch?**

Try the `/team-onboarding` command, which was added in Claude Code 2.1.101:

```
/team-onboarding
```

It generates a ramp-up guide for a teammate. The material for the guide comes from your local Claude Code usage, so the person who runs the command is the one whose usage it draws on.